`bash` belongs to the agent toolset of Claude Managed Agents (beta header `managed-agents-2026-04-01`), and it can be switched off without losing the other tools. In the body of `POST /v1/agents`, the `agent_toolset_20260401` entry sets `"enabled": true` in `default_config`, so the toolset is on by default, and its `configs` array lists `bash` as an exception:

```json
{
  "type": "agent_toolset_20260401",
  "default_config": { "enabled": true },
  "configs": [
    { "name": "bash", "enabled": false }
  ]
}
```

The web tools `web_fetch` and `web_search` need `configs` entries of their own to be turned off, which is the right choice unless the job needs the web.